**What tracing settings can go in the Anthropic PHP `Client` constructor?**

*Experienced with OpenTelemetry, new to this SDK. I want one Claude API client to report to a provider I choose, and I want content captured in its traces. Is there a constructor option, or do I have to wrap calls myself?*

There's a constructor option. In the Anthropic PHP SDK, `Client` takes a named argument called `openTelemetry`, and an array there covers both of your needs:

```php
use Anthropic\Client;

$client = new Client(
    openTelemetry: ['tracerProvider' => $tracerProvider, 'traces' => ['contentMode' => 'content']],
);
```

The `tracerProvider` key makes this client use the specific provider you pass. Setting `contentMode` to `'content'` makes it record content in its traces. Watch the nesting: `contentMode` sits inside the `traces` array, while `tracerProvider` is at the top level.